**Shared issuers on an Okta authorization server**

An Okta authorization server stamps the same issuer on tokens for all service apps beneath it. For Workload Identity Federation to the Claude API, this carries a security risk: the issuer alone cannot tell one app from another. If an Anthropic federation rule, which decides which identity tokens may be exchanged, has no `subject_prefix` in its `match` block, it matches every service app on that server. Any team able to register a service app there could then obtain a federated Anthropic token.